"Getting Started with Claude Design" is a webinar from Anthropic that is available on demand. It has three topics. The first is when to use Claude Design, Anthropic's tool for making decks, one-pagers and prototypes. The second is how to import a company's design system so that outputs follow its brand guidelines. The third is how to go from a brief to a final export. The featured speakers are Dan Gearhardt, VP of Transformation at SimpliSafe, and Katie Hill of Product Marketing at Anthropic.